**Behavioral data for customer personas in Claude**

Behavioral data is the input that lets Claude ground customer personas in what customers really do. For a persona task, give Claude these kinds of material:

- Customers' own descriptions of their problems
- Frequently asked support questions
- Peak times when customers seek assistance
- Features that customers mention, and features they leave unmentioned
- How customers discuss competitor solutions

With this evidence, Claude's profiles of customer types come from observed behavior rather than from assumptions.